Lena edits the blog for a company that sells garden supplies online. She has a small writing budget and a long list of possible topics, and she cannot tell which articles would help the brand appear when shoppers turn to AI for answers. She wants evidence before she assigns the next piece.

AirOps addresses this in its Claude Marketplace listing for the AirOps AI Marketing Platform, under the name "Build an AI content program." AirOps says users can measure how their brand shows up, identify key content opportunities, and publish content that closes those gaps. For Lena, measuring would show where the brand stands, the identified opportunities would point to topics worth covering, and publishing would be the step that fills them. The platform is powered by Claude.